The smallest valid declaration of computer use in a Claude API `tools` array holds a single key:

```json
{ "type": "computer_toolset_20260801" }
```

Per-member settings, a prompt caching breakpoint and a caller setting can be added when wanted, through `configs`, `cache_control` and `allowed_callers` respectively, and none of them is mandatory. The caller setting offers no real choice, because anything other than `["direct"]` is unsupported. Like the browser use toolset, this declaration follows the shared rules for client toolsets. It is the computer use toolset entry, and `type` is its only required parameter.